An entity controller wants to reconcile intercompany balances in Claude Cowork this week, but the Finance plugin isn't available to him. His company's admin manages plugins and has not made it available yet, so he assumes the reconciliation must wait for next month.

It does not have to wait. For intercompany reconciliation in Cowork the Finance plugin is optional: when an admin manages plugins and it is not yet available, he can skip that setup step, because the reconciliation prompt works without it. He puts both subledger exports, the FX rate sheet and his journal entry template in one folder, points Cowork at the folder, and writes the request in plain language, asking it to normalize FX to USD at the month-end rate, fuzzy-match by amount and reference, sort the differences into timing, rounding and true breaks, and draft a journal entry for every true break.